Trillions of lines of code per year is the scanning volume claimed for one application security platform on the Claude Marketplace. The figure comes from the product's own listing, which gives it as an annual amount. The platform is Checkmarx, which security teams and developers rely on to catch and repair vulnerabilities ahead of shipping code.